**Q: Am I right that npm is the preferred way to add the Zoom Video SDK for Web to a project? What's the package called?**

You are right. The `video-sdk/web` skill in the partner-built Zoom plugin for Claude marks npm as the recommended installation method for the Zoom Video SDK for Web, and the package is `@zoom/videosdk`. Install it from the command line:

```bash
npm install @zoom/videosdk
```

Then import it in your JavaScript under the name `ZoomVideo`:

```javascript
import ZoomVideo from '@zoom/videosdk';
```

The skill also describes loading the SDK from a CDN script, but npm is the route that it labels as recommended.